The variance-analysis skill in Anthropic's finance plugin sets an investigation priority for cases where multiple variances exceed their thresholds. The order is:

1. Largest absolute dollar variance, which has the biggest P&L (profit and loss) impact.
2. Largest percentage variance, which may indicate a process issue or error.
3. Unexpected direction, meaning a variance opposite to trend or expectation.
4. New variance, an item that was on track and is now off.
5. Cumulative/trending variance, which grows each period.